Volunteers at a regional food bank rotate constantly, and shift leaders change each season. Dana, who codes for the charity on weekends, wants to sync the volunteer roster with its common area in Zoom chat, including who has the administrator role.

That area is a Zoom Team Chat shared space, and its membership endpoints have five OAuth scopes (permission strings) in the granular scopes reference of the Zoom plugin for Claude, found in Anthropic's knowledge-work-plugins repository. Adding members uses `team_chat:write:shared_space_members`, removing them uses `team_chat:delete:shared_space_members`, and listing them uses `team_chat:read:list_shared_space_members`. Promoting members to administrators uses `team_chat:write:shared_space_administrators`. Demoting administrators to members uses `team_chat:delete:shared_space_administrators`, so a demotion falls under `delete` even though the person becomes a member. Each of the five also has an `:admin` variant, for example `team_chat:write:shared_space_members:admin`.